**Q: If Claude throws away a thinking block I replayed, do I still pay for it?**

You don't. Preserved thinking, on models such as Claude Fable 5.2 and Claude Haiku 5.5, checks replayed `thinking` blocks, and a block dropped by those checks is not billed. That holds whichever `reason` applies: `prefix_binding_mismatch`, `model_binding_mismatch` or `organization_binding_mismatch`.

The entry type in the `input_transformations` response field (beta header `thinking-binding-controls-2026-08-01`) tells you the billing outcome. A `thinking_dropped` block was removed and costs nothing. A `thinking_mismatch_allowed` block failed the prefix check but still reached the model unchanged, so it is billed. That second case is possible on Claude Fable 5.1, for example, when `prefix_mismatch_behavior` is unset.